Gamma is an AI-powered presentation platform and a customer of Anthropic. It went viral after launching in March 2023, and as it scaled, its team grew concerned about both output quality and costs. According to Anthropic's customer story about the company, Claude helped Gamma lower costs while increasing user satisfaction by 30% and conversions from free to paid by 20%. Those gains followed an A/B test in which Gamma compared Claude 3 Haiku with the language model solution it had been using.